Deciding responsibly when AI should be used, and how, is one of the concerns that Claude Academy's course "AI Fluency for small businesses" raises for owners. Within the 4D Framework, the four-competency foundation of AI Fluency (efficient, effective, ethical and safe AI use), those decisions are guided by Delegation and Diligence working as a pair, which the course calls the Delegation-Diligence loop.